**`CLIENT_ASSERTION_FILE` in Python**

`CLIENT_ASSERTION_FILE` is an environment variable naming the file that holds your app's client assertion, a JWT. Linked billing (Claude Platform OAuth, beta) expects that JWT beside the client ID in the pushed authorization request, the back-end call that starts an approval. The JWT goes in `client_assertion`, and `client_assertion_type` takes the URN shown here. Read the file for each request, because the JWT in it rotates.

```python
import os
from pathlib import Path

assertion_file = Path(os.environ["CLIENT_ASSERTION_FILE"])
assertion_fields = {
    "client_assertion_type": "urn:ietf:params:oauth:client-assertion-type:jwt-bearer",
    "client_assertion": assertion_file.read_text().strip(),
}
```